**Surely a screenshot or a network log is safer than page text? Those come from the browser itself.**

They still carry what the page produced. With the beta browser toolset in the Claude Python and TypeScript SDKs, treat everything a page returns as untrusted. That covers page text, screenshots, console entries, network entries, tab titles, and download names, and none of them gets an exemption for looking like browser metadata.

One place this matters is an approval prompt. When your `confirm` callable shows a person the page's URL and the call's input, first escape every character outside printable ASCII, because both can carry text from the page.